Helping local partners get access to AI and put it to use is the opportunity Nayid Orozco named when asked by Anthropic about the next step for a humanitarian Claude deployment. The idea, in Orozco's account, is that the organization should not be the only one using the technology, given how many mostly local partners it works alongside. Orozco manages AI solutions and delivery at Prosper Global, the organization in question.